Henrik administers Macs at a manufacturing company and wants nobody signing in to Claude Duet for Mac with any Claude account. He set `bootstrapUrl` in the app's configuration profile (preference domain `com.anthropic.aibo.macOS`), yet people still get in.

Blocking all Claude accounts takes two settings together, one from each group:

1. `inferenceProvider` or `bootstrapUrl`
2. `deploymentMode` set to `3p`, or `disableDeploymentModeChooser` set to `true`

Henrik has only the first, so he adds `deploymentMode` set to `3p`. He should then check two things that undo the result. `bootstrapUrl` doesn't count when `bootstrapEnabled` is `false`, and `deploymentMode` set to `1p` lifts the block. The values count only when the profile enforces them. Sign-in limits apply the next time the app opens, so he reopens Claude Duet before testing.